**I'm nervous about an assistant touching my books. My understanding is that restock can't pay a vendor or post anything until I agree. Have I got that right?**

Yes, and on payment the rule is stricter than that. In the `restock` skill of Anthropic's Small Business plugin, the coding-approval gate that belongs to the `ap-processor` skill still holds. Nothing is written to the ledger until the owner says yes, and nothing lands as a bill or as a payment. When the right code is uncertain for a new vendor, `ap-processor` asks instead of guessing. No money moves in `restock` at all, even with approval. Paying for the goods that arrive is handled by a different command, `/pay-the-bills`.